A math homework helper lets Claude run code to check answers. Some problems stop partway more than once, and the developer's single retry isn't enough. She also wants a cap on requests per question.

A bounded loop fits. The Claude Messages API returns `stop_reason` `pause_turn` when its server-side tool loop reaches the iteration limit (default 10). This Python function resends up to `max_requests` times, returns as soon as the turn isn't paused, and carries the container ID forward so files survive:

```python
def handle_server_tool_conversation(client, user_query, tools, max_requests=5):
    messages = [{"role": "user", "content": user_query}]
    container_id = None

    for _ in range(max_requests):
        response = client.messages.create(
            model="claude-opus-5-6",
            max_tokens=4096,
            messages=messages,
            tools=tools,
            container=container_id,
        )
        if response.stop_reason != "pause_turn":
            return response
        messages.append({"role": "assistant", "content": response.content})
        if response.container:
            container_id = response.container.id

    return response
```

If the turn is still paused after `max_requests` requests, the function returns the last response. A request with Resumable Messages (beta) enabled needs the resumption token instead.